Darwinbox's MCP server, the link between Claude and the Darwinbox HR platform, includes recruitment and onboarding tools in its Claude marketplace listing. Among them are `darwinbox_add_candidate_form`, `darwinbox_add_candidate_tags`, `darwinbox_are_shortlist_screen_enabled`, `darwinbox_blacklist_candidates`, `darwinbox_assign_recruiter`, `darwinbox_assign_buddy`, `darwinbox_assign_manager`, `darwinbox_assign_onboarding_spoc`, `darwinbox_assign_verification` and `darwinbox_activate_employee`. They run as the signed-in user, with that person's existing Darwinbox role permissions.